**`SIGINT` handling in the Zoom plugin's complete RTMS bot**

`SIGINT` is the signal on which the complete RTMS (Real-Time Media Streams) bot in the Zoom plugin's example shuts down gracefully. The handler calls `rtms.cleanup()`, which closes the bot's WebSockets, and then `process.exit(0)`. An error during setup takes a different path: the bot, whose code is in Anthropic's knowledge-work-plugins repository, logs an ABORT message and exits with `process.exit(1)`.

```javascript
process.on('SIGINT', () => {
    console.log('[RTMS] Shutting down...');
    rtms.cleanup();
    process.exit(0);
});
```